A bike-rental startup's Ruby developer is adapting a colleague's Python snippet for a multi-turn booking chat and wants to know which lines translate directly.

The snippet uses the SDK helper for message threads, a beta Claude Messages API feature that briefly stores a conversation so that later requests send only new messages. The helper behaves the same across these SDKs, but the method that sends a turn is named differently, and Ruby is the outlier.

| SDK | Helper available from | Sending a turn |
| --- | --- | --- |
| Python | 2.2.0 | `thread.send(...)` |
| TypeScript | 1.2.0 | `await thread.send(...)` |
| Java | 3.2.0 | `thread.send("...")` |
| PHP | 1.2.0 | `$thread->send([...])` |
| C# | 13.2.0 | `await thread.Send(...)` |
| Go | v2.2.0 | `thread.Send(ctx, anthropic.BetaMessageThreadSendParams{...})` |
| Ruby | 2.2.0 | `thread.send_message({...})` |

Each Python `send` call therefore becomes `send_message` in the booking chat.